**Q: A tool I want in my Anthropic TypeScript SDK ecosystem test project sets itself up through `postinstall`. Will that script run? And what about something like esbuild?**

The script will not run. The ecosystem test runner has two install steps, a frozen install from the project's lockfile and then the addition of the SDK tarball. Neither of them runs dependency lifecycle scripts, because the runner uses `--ignore-scripts` and its equivalents. A project therefore cannot rely on a `postinstall`.

esbuild is fine. Prebuilt binaries that ship as `optionalDependencies` still work, and esbuild, workerd and rolldown are examples of these.